Priya's logistics company runs Claude agents through three setups: one team calls Anthropic directly, another works on AWS, and a third on Google Cloud. She wonders whether changing an agent's run times needs three separate scripts.

It mostly needs one. In Managed Agents, a deployment binds an agent to an environment, credentials, initial events and an optional schedule. The beta Update Deployment endpoint, `POST /v1/deployments/{deployment_id}`, is callable on the Claude API at `api.anthropic.com`, on Claude Platform on AWS, and on Google Cloud (Anthropic managed).

Her script can share the JSON body and three headers across all three: `Content-Type: application/json`, `anthropic-version: 2026-10-21` and `anthropic-beta: managed-agents-2026-04-01`. What she has to switch per platform is the URL and the authentication. The AWS request additionally carries an `anthropic-workspace-id` header.